**Q: We keep some of our numbers in a tool that report-pack doesn't mention anywhere. Are we just out of luck, or is there a way to bring it in?**

There is a way. The report-pack skill in Anthropic's Small Business plugin treats the connectors it names as "the tested paths, not a wall." A connector is a link that lets Claude use an outside tool. If you want the report flow to use a tool that isn't connected or isn't listed, the skill tells Claude to offer another skill, `build-connector`, which handles setting up the connection. So an unlisted tool is a prompt for that offer, and the named connectors mark what has been tested without limiting what you can use.